Observe mode is the state in which both Claude Approvals starter policies begin. In it, the **Claude Approvals** check on a GitHub pull request shows what the policy would decide, and the check normally counts as passing. The starter policies, "Let Claude approve when Code Review passes" and "Keep two people on each change", set it with one line in `.claude/approvals.yml`:

```yaml
mode: observe
```